**Two modes of `tres-request-skill-update`**

`tres-request-skill-update`, the TRES Finance plugin's feedback skill for Claude Code, operates in two modes. In explicit feedback mode, the user asks to submit feedback or report a bug, and the full guided flow begins at Step 1. In end-of-conversation mode, the user signals that the task is done with words like "thanks", "that's all" or "looks good"; the skill then offers a quick, non-intrusive nudge and moves to the full flow only if the user opts in.